**tres-data-collection-commit: the proposed wait-for-completion step**

The tres-data-collection-commit skill in the TRES Finance plugin describes a future enhancement that is not implemented in v1. Under the proposal, the skill would optionally wait for a Commit, the TRES on-chain data-collection job, to complete. It would poll `internalAccount.status` until every targeted wallet is back to `READY` and `lastSyncedAt` is newer than the trigger time. At that point it would notify the user that the balance validation skill can safely be run.